A recipe app's search tool returns matching recipes, and the developer wants Claude to also see a short note: quantities are listed for four servings. Appending that note as its own item in the tool's output gets the request rejected.

In the Claude API, a `tool_result` that contains `search_result` blocks (citable content with a `source` and `title`) cannot hold other block types. The place for supporting text is inside one of the search results, as another text block in its `content` array:

```json
{
  "type": "search_result",
  "source": "https://example.com/recipes/lentil-soup",
  "title": "Lentil Soup",
  "content": [
    { "type": "text", "text": "Simmer the lentils for 25 minutes." },
    { "type": "text", "text": "Note: quantities are for four servings." }
  ],
  "citations": { "enabled": true }
}
```

Placed there, the note passes validation. It also becomes citable, so Claude can attribute a statement about serving size to that result just like the recipe text.